**Q: A coworker and I have separate API keys in the same workspace. Surely the files I upload for Claude belong to my key alone?**

They don't. In the Files API, an uploaded file is accessible to the entire workspace. Any API key with access to that workspace, your coworker's included, can access any file uploaded there, whichever key did the uploading.

Nothing narrower applies either: files aren't scoped to an end user, a conversation or a session. A file that you uploaded for one chat stays reachable from other requests in that workspace. The workspace is the isolation boundary, so files that must stay apart from your coworker's need their own workspace, accessed only with keys scoped to it.